**Q: Cache reads went to zero overnight. I've stared at my requests and can't spot a difference. Anything in the Claude API that tells me why?**

Use cache diagnostics. When prompt cache reads on the Claude API drop to zero and the cause isn't visible to you, cache diagnostics shows what changed.

It helps to know the usual causes when reading the result. Prompt caching works only while the prefix, the repeated start of the prompt, stays identical. A timestamp or request ID at the top of the system prompt breaks the match, editing an earlier turn restarts the cache from that point, and changing the tools, thinking, effort, or model invalidates some or all of it. You can watch `usage.cache_read_input_tokens` to see whether reads come back after a fix.